**`input_json_delta`: one per browser member call**

`input_json_delta` is how a tool call's `input` reaches you in a streamed Claude API response. For member tools of the browser use tool (`browser_toolset_20260801`), such as `navigate` or `type`, the whole `input` comes in one complete delta rather than in fragments. Receiving it isn't the signal to act, though. Let the assistant turn finish first, and only then run the batch of browser calls that it contains.